**Q: What are "installation settings" on a Claude organization plugin, and how can I read the current ones?**

In the Claude platform's beta organization Plugins API, installation settings say which members an organization-owned Plugin is for. A setting applies either to the whole organization or to one RBAC Group. To read them, call List Plugin Installation Settings with the Plugin's ID:

```
GET /v1/organizations/plugins/{plugin_id}/installation_settings
```

The settings are ordered with the most recently created one first. The endpoint is defined for Plugins that the organization owns.